A wedding-planner assistant built in Java has two growing pains. Couples expect Claude to keep notes on their choices, and the vendor tools have become so numerous that the developer wants Claude to search among them by pattern.

Claude Platform offers the memory tool for the first need and the regex tool search tool for the second. Both are non-beta in the Anthropic Java SDK: the classes come from `com.anthropic.models.messages`, and requests go through `client.messages()`.

Their builders differ in one respect. `MemoryTool20250818` is added with a bare builder, while `ToolSearchToolRegex20251119` also has its type set.

```java
.addTool(MemoryTool20250818.builder().build())
.addTool(ToolSearchToolRegex20251119.builder()
    .type(ToolSearchToolRegex20251119.Type.TOOL_SEARCH_TOOL_REGEX_20251119)
    .build())
```

A developer who copies the memory line as a pattern for tool search needs to add the `.type(...)` call before `.build()`.